A developer at a bike-rental company built an agent with the TypeScript Agent SDK. Its in-process MCP server has several tools, and only `cancel_booking` needs stricter handling than the rest.

`McpServerToolPolicy` fits this need. It is one entry in the `tools` list of an `McpSdkServerConfigWithInstance`, the configuration for an in-process MCP server. Each entry names one of the server's tools and sets the permission policy for calls to it. She spreads what `createSdkMcpServer()` returns and adds the list beside it, because the function's own `tools` option takes tool definitions, not policy entries:

```typescript
const rentals = createSdkMcpServer({ name: "rentals", tools: [cancelBooking] });

const options = {
  mcpServers: {
    rentals: {
      ...rentals,
      tools: [{ name: "cancel_booking", permission_policy: "always_ask" as const }]
    }
  }
};
```

The policy list requires Agent SDK v0.3.301 or later and Claude Code v2.1.301 or later.